Gradual rollout is the approach Anthropic recommends for migrating Claude Enterprise members to custom roles, whether the organization uses group mappings or the bulk assignment tool. It begins with a pilot group of one team or department. After migration, verify that the pilot group has the correct feature access based on its group and role assignments. If something isn't right, switch the affected members back to their previous role while you adjust, and expand to more members once the setup is confirmed to work.